The policy-starter skill in Anthropic's ai-governance-legal plugin (claude-for-legal repository) sets a fixed order of work for drafting an AI usage policy. Claude first reads the practice profile, the file describing the team's setup. Next comes a scope interview, followed by a web search for current model policies and guidance. Claude then drafts the selected policy sections, outputs the draft package with its header, sources block, reviewer note and adoption checklist, and finishes with a next-steps decision tree.